**Q: My understanding is that the quality review in `/feature-dev` runs three reviewers at the same time, each looking at something different. Correct?**

Yes. Phase 6, Quality Review, of Anthropic's Feature Development Plugin launches 3 `code-reviewer` agents in parallel, and each has its own focus:

- **Simplicity/DRY/Elegance** covers code quality and maintainability.
- **Bugs/Correctness** covers functional correctness and logic errors.
- **Conventions/Abstractions** covers project standards and patterns.

The stated goal of the phase is to ensure the code is simple, DRY, elegant and functionally correct. It follows Phase 5, where the feature is implemented, and comes before the final summary in Phase 7.